Server tool results, such as output from web search, web fetch or code execution, receive a cache breakpoint that the Claude API adds by itself. It is placed on the result before the next iteration of the agentic loop runs, so later iterations within that request read the growing prefix from cache rather than reprocessing it. One condition applies: the request must already include at least one `cache_control` marker. Requests that don't use prompt caching get no automatic breakpoint.